**I'm applying for several positions at once. Am I right that the Parcel plugin for Claude helps with more than just resumes?**

Yes. Resumes are one part of what the Parcel plugin covers, according to its listing in the Claude marketplace. The listing describes three kinds of task: comparing job roles, tailoring resumes and cover letters, and preparing for interviews. It says that this work is done "using your saved career profile and job details." For someone with several applications open, the listing's description means that Parcel can be used to weigh the roles against each other, adapt a resume and cover letter to a position, and get ready for interviews. Parcel was made by Simon Ho.